"It's all automatic, so there's nothing left to maintain," says the handover note for a board-game marketplace's link between Claude agents and its private listings MCP server. The engineer inheriting it wants to check that claim.

The link is an MCP tunnel on Claude Platform (research preview) using programmatic access, and the note overstates what that mode covers. The tunnel stack fetches the tunnel token through the Tunnels API and generates the CA and server certificate locally. The private key never leaves your environment, and only the CA's public certificate is registered with Anthropic.

Two jobs remain with the team. They are responsible for securing the private keys, and for renewing the server certificate before it expires. The corrected handover note should say where the keys are kept and who tracks the server certificate's expiry date.